**Q: How do I blur, replace or clear someone's background with the Zoom Video SDK for Web? And can users see it first?**

Call `updateVirtualBackgroundImage(image)` on the Stream object, which `getMediaStream()` returns after joining. The API reference in the partner-built Zoom plugin lists three options: `'blur'` blurs the background, a URL sets a custom image, and `undefined` removes the virtual background. To let users see the effect, `previewVirtualBackground(canvas, image)` starts a preview and `stopPreviewVirtualBackground()` ends it. The status getter has an unusual spelling: `getVirtualbackgroundStatus()`, with a lowercase "b" in "background". It returns a `VirtualBackgroundStatus`.

```typescript
stream.updateVirtualBackgroundImage('blur');
stream.updateVirtualBackgroundImage('https://example.com/image.jpg');
stream.updateVirtualBackgroundImage(undefined); // remove
const status = stream.getVirtualbackgroundStatus();
```